**I've turned off every other Claude Code mod, the logged reason isn't in my code, and the debug log still shows `settings.read: refused to the engine`. Am I stuck with the wrong settings until this clears?**

No. Take the keys that your mod's `settings.read` hook returns and set them in a settings file instead. The log line means Claude Code's request for settings was refused, so it discarded the values that hooks returned. Values in a settings file aren't part of what gets discarded: they still apply while that line appears. This is the step to take when the line persists with no other mod left on, since turning mods off can't narrow it down any further.